The Schedule toggle appears when a user creates or edits a shortcut (a saved workflow) in the classic side panel of Claude in Chrome, the extension for paid plan users. After toggling it on, the user chooses the frequency, sets the date and time, and selects which model to use. Claude runs the workflow at the specified time and sends a notification when it is done or needs input.